**Q: Can a SaaS vendor end up with AI training rights when the contract never mentions training?**

According to the saas-msa-review skill in Anthropic's claude-for-legal commercial-legal plugin, it can, through an implicit grant via policy. The skill has Claude ask whether the contract incorporates the vendor's privacy policy or terms of service by reference, and whether the vendor could add training rights through a unilateral policy update. It calls this wording a training-rights grant waiting to happen: "The parties agree to the Provider's Privacy Policy as updated from time to time". It also flags "service improvement" or "analytics" catch-alls, and "usage data" definitions that carve logs and telemetry out of Customer Data so data-use restrictions don't apply.